A high school biology teacher wants real studies for a genetics unit, and her department has no money for research subscriptions. She has put off letting Claude search the medical literature because she assumed that it would bring an extra charge.

Claude's PubMed connector is free for all Claude users. PubMed itself, the database that the connector links Claude to, is a free public resource provided by the U.S. National Library of Medicine. To turn the connector on, an individual user goes to Settings > Connectors, finds "PubMed" and clicks "Connect".

She can then ask something like "Show me research on CRISPR gene editing from the last month." One limit applies to what Claude can read in full: the complete text is available only for articles in PubMed Central, the free full-text archive of biomedical literature.